**Q: Running `claude plugin eval .` printed `single-arm (no Δ)` and named my cases that continue a saved conversation. Why are those skipped in the comparison?**

Those cases still ran, but only with the plugin loaded. In Claude Code plugin evals, a case with `context.history_file` resumes a recorded `.jsonl` transcript. When the target is a path such as `.` rather than an installed plugin's name, such a case runs only the with-arm by default, on the assumption that the recorded conversation already reflects the plugin. It gets no `W/OUT` score or `Δ` (with-plugin score minus without-plugin score), and the run prints that notice on stderr naming the affected cases. To compare the resumed turn with and without the plugin, request both arms:

```bash
claude plugin eval . --ablation with-without
```